**Leaving the `budget_reached` state**

`budget_reached` marks a Claude Managed Agents (beta) session that went `idle` at its budget, where a `user.message` returns 400. Raising or removing the budget has two effects: the session accepts messages again, and the workflow runs that the budget paused resume. A workflow run is the execution of a program the agent wrote to run many agents. Runs that an interrupt also paused are the exception and don't resume from the budget change. For those, follow up with a `user.message` asking the agent to continue its runs.